**Finding your instruction text on the old device**

Before version 19.9903.0, the instruction text that a user wrote for Claude sits in two places: **Settings > Appearance** has **Instructions for Claude**, and **Settings > Cowork** has **Global instructions**. In 19.9903.0 or later, it is at **Settings > Your Claude**. The location matters when changing devices, since the user has to copy this text to the new device themselves. An export from Claude Desktop on third-party (3P) leaves **Instructions for Claude** behind.